**Why load-test settings match across MCP Inspector clients**

Someone who learns the load-test settings in the MCP Inspector web client can move to the CLI or to mcpdo without relearning them. The settings carry identical meanings, the defaults do not change, and the fields of the latency and error-rate summary are read the same way in each. This consistency comes from the design of load testing in the Inspector: the web client, the CLI and mcpdo are three front ends to one engine.